Claude Code has let Joel Hron, the CTO of Thomson Reuters, "be far more technical again," in his own words. As reported in Anthropic's July 8, 2026 article about how Thomson Reuters builds AI for high-stakes professional work, the effect he pointed to was speed of reorientation. When Hron returned to a codebase he had not touched in months, Claude Code got him up to speed within minutes, where the same catch-up would otherwise have taken a day.